**I'm curious about the whisky maker in the IFS Nexus Black story. Who was it, and what was going wrong before they brought in Resolve?**

The company is William Grant & Sons, whose distilleries produce Grant's whisky and Hendrick's gin. It had just completed a major expansion at its facility on Scotland's west coast, and it saw an opportunity to make operations more efficient. The obstacle was fragmented data, which left technicians reacting to problems instead of preventing them. Anthropic's customer story puts the share of reactive repairs at 38% and says they led to costly downtime. The distillery then adopted Resolve, the AI assistant that IFS Nexus Black built on Claude.